Informatica Data Exploration is a plugin listed in the Claude marketplace on claude.com. It is an MCP (Model Context Protocol) server of the domain-agent kind, and its domain is data exploration and MDM (master data management) entity discovery in IDMC, Informatica's data management platform. The listing carries an "Add to Claude" option.